**Q: What's the actual difference between a foreground and a background subagent in Claude Code?**

The difference is whether your main conversation has to wait. A subagent is a specialized assistant that handles a task in its own context window, and Claude Code can run one in either mode.

A foreground subagent blocks the main conversation until it completes. If it needs permission for something along the way, that prompt is passed through to you as it comes up.

A background subagent runs concurrently, so you can keep working in the main conversation while it does its job. Its permission prompts also reach you in the main session, labeled with the name of the subagent that is asking.